**Lost track of a session ID?**

If you no longer have the create response for a Claude Managed Agents session, its ID can still be copied from the Claude Console or from the CLI listing below. An ID such as `sesn_011CZkZAtmR3yMPDzynEDxu7` tells the `ant` CLI which session in your workspace to follow, so you pass it to `ant beta:sessions connect` (CLI 1.32.0 or later).

```bash
ant beta:sessions list
ant beta:sessions connect sesn_011CZkZAtmR3yMPDzynEDxu7
```